**Going over the repository limit (Claude Tag API, beta)**

Two things are measured against the limit when an update adds a repository entry through the beta Claude Tag organization API: the request itself, and the Bundle, the resource that grants access to repositories. If either would hold more than the limit, the update fails with status 400. The code reported in that case is `repository_limit_exceeded`, and the accompanying details object is `BetaRepositoryLimitExceededErrorDetails`.

```
error_code: "repository_limit_exceeded"
details: BetaRepositoryLimitExceededErrorDetails
```